# Worked example: the `PendingRequest` sketch in MCP SEP-1686

SEP-1686 (created 2025-10-20), the historical record of the experimental tasks feature in the Model Context Protocol's `2025-11-25` specification, includes TypeScript pseudocode showing how an SDK could wrap tasks. The code is non-normative and was written against the v1 SDKs. A task tracks a request by task ID so that its result can be fetched later.

A host application starts a tool call with a new low-level method, `beginCallTool`, which returns a `PendingRequest`:

```typescript
const pending: PendingRequest<CallToolResult> = await client.beginCallTool(
  {
    name: "analyze_dataset",
    arguments: { dataset: "large_file.csv" },
  },
  CallToolResultSchema,
  {
    keepAlive: 3600000,
  },
);

const result = await pending.result({
  onTaskStatus: async (task) => {
    await sendLatestStateSomewhere(task);
  },
});
```

The host code assumes that tasks are supported, and the SDK handles the fallback case internally. Inside `result()`, the steps are these:

1. With no `onTaskStatus` listener or no task ID, the method simply blocks for the direct result.
2. Otherwise `Promise.any` returns whichever path succeeds first, or a failure if all fail. One path is the direct result. The other waits for a `notifications/tasks/created` notification for the task ID and then polls.
3. The polling path calls `getTask`, hands the task to `onTaskStatus`, and sleeps for the task's `pollFrequency` or a default interval. It repeats until the task is terminal and then calls `getTaskResult`.

Since basic request semantics are unchanged, the existing form `client.callTool(params, CallToolResultSchema)` keeps working. The sketch refactors its body to two lines:

```typescript
const request = await this.beginCallTool(params, resultSchema);
return request.result();
```